Nansen, a crypto analytics plugin in the Claude marketplace, can screen for opportunities in two ways. It can discover tokens using filters for market, flow, sector, age and trader. It can also screen perps (perpetual futures) on Hyperliquid, where the criteria are open interest, funding and netflow. Both kinds of screening appear in the plugin's listing.